Priya administers Claude for a logistics company and has already configured a provider, a model list and several tool limits for her organization. When the backend team starts working in their shells, she wonders whether she has to configure everything a second time. Much of it carries over. Claude Code in the terminal follows many of the fields that an administrator sets in the Enterprise Admin Console under **Organization settings > Desktop 3P**. Those fields sit on six pages: **Connection**, **Capabilities**, **Connectors**, **Plugins**, **Telemetry & updates**, and **Appearance**. Priya still has to check field by field, because some behave differently in the terminal. **Managed MCP servers** are not added there, **Desktop telemetry export level** has no effect, and **Built-in tool policy** requires Claude Code 2.1.339 or later.